`_meta` is the object on an MCP resource through which a server MAY expose additional `SKILL.md` frontmatter fields, according to SEP-2640, the MCP Skills Extension created on 2026-04-23. The frontmatter's `name` and `description` already map to resource fields of their own, so `_meta` is for fields beyond those. When `_meta` keys are used for skill resources, implementations SHOULD start them with this reverse-domain prefix:

```
io.modelcontextprotocol.skills/
```